# Code review: options for a cleanup agent (Python Agent SDK)

The author wants an agent that edits files, never uses the shell, and follows up on an earlier session.

```python
import sys
from claude_agent_sdk import ClaudeAgentOptions

options = ClaudeAgentOptions(
    allowed_tools=["Edit", "Write"],
    resume=previous_id,
    session_id="cleanup-run-2",
    debug_stderr=sys.stdout,
)
```

**1. `allowed_tools` does not keep the shell out.** That list auto-approves the named tools, except for calls that still need approval, and Claude remains able to call the session's other tools. Blocking is the job of `disallowed_tools`. Because the goal is no shell at all, use the bare name `"Bash"`, which removes the tool from Claude's context. A scoped rule like `"Bash(rm *)"` is narrower: the tool stays, and calls matching the command as written are denied in every permission mode, even `bypassPermissions`. If a task-tracking tool is added to `allowed_tools` later, Claude Code will also opt the session in to those tools.

**2. `session_id` has two problems.** It must be a valid UUID, which `"cleanup-run-2"` is not. It also can't be combined with `resume` or `continue_conversation` unless `fork_session` is set too. Drop it here.

**3. `debug_stderr` has no effect.** It is deprecated and ignored by the SDK. The `stderr` callback, a function that takes a string, receives the CLI's stderr output.

**4. No turn limit is set.** `max_turns` defaults to `None`; give it an integer to set the maximum number of agentic turns.

Suggested version, where `previous_id` is the stored ID of the earlier session:

```python
options = ClaudeAgentOptions(
    allowed_tools=["Edit", "Write"],
    disallowed_tools=["Bash"],
    resume=previous_id,
    stderr=print,
    max_turns=10,
)
```